**Why per-Slack-user rows can fall short**

Adding up Claude Tag (Claude in Slack) cost by Slack member can yield less than the Claude Tag total. Some usage belongs to no single person, for example channel `monitoring` or `proactive` replies that Claude started, and that usage carries a null ID, as does anything outside Claude Tag. The IDs that do appear are Slack's own (`U0123ABCDEF`, for instance) rather than claude.ai IDs. In the legacy Claude Enterprise per-user cost report, `/v1/organizations/analytics/user_cost_report`, this field is `claude_tag_user_id`, populated only when listed in `group_by[]`.